`age_verified` is a retired activity type in the Claude Compliance API. It meant that a user's age was verified. The activity feed at `GET /v1/compliance/activities` no longer records age verifications, so no new activities of this type are added to it. Activities of type `age_verified` that were recorded earlier are still returned, which means a client reading the feed can continue to encounter them.